**Decision guide: does a task fit the StackHawk API plugin?**

Three questions help match a task against what the Claude marketplace listing for StackHawk API says the plugin does.

*Does the task involve the StackHawk platform?* The plugin works by querying the StackHawk platform API. The skill that it includes, named "api", is meant for cases in which a user or agent needs to query that platform, so the platform is the first condition for a match.

*Is the goal one of the listed purposes?* The skill's description names security reporting, findings analysis, and app management. The plugin's own summary gives nearly the same list, with slightly more specific wording for the first item: "security posture reporting, findings analysis, and app management." A task that falls under any one of these fits the stated use.

*Which parts of the job need guidance?* The listing claims that the plugin guides agents through authentication, data retrieval, and result presentation. An agent that has to authenticate to the StackHawk platform API, pull data, and then present the results is facing the three areas that the plugin says it covers.

Wording offers one more clue. The "api" skill lists triggers, meaning phrases tied to its use, and these include "stackhawk api" and "security posture". A request such as "Report on our security posture using the stackhawk api" contains both phrases, concerns the StackHawk platform, and asks for security posture reporting, so it lines up with the skill's description on each count.